**I've got months of chats and projects in the standalone Claude Science app. I'm assuming none of that shows up in Claude automatically when access moves over?**

Your assumption is correct. Anthropic's December 2, 2026 changelog entry on Claude Science (beta) moving into Claude states that chats, projects, and artifacts from the standalone app don't move into Claude on their own. Prior work remains on the computer or device where you used the standalone app. If you ran it on a lab workstation, for example, that workstation is where your earlier Claude Science work stays, and opening Claude on the web or in the desktop app will not bring it over by itself.